The graphing skill of the claude-tag-data-viz plugin advises Claude to label bars with their values when a chart has roughly a dozen bars or fewer. Its stated reason is that "Axes and gridlines are for reading trends, not exact values." The threshold is approximate, and the advice sits among the skill's defaults for good charts, which may be set aside when the data argues otherwise.